It has been a while since Helena, a systems administrator at an architecture firm, attached the firm's own encryption key to its Anthropic Workspace. She wants fresh key material and is about to paste a new key's ID into her Terraform file.

That edit would not work. In the Anthropic Terraform provider, `external_key_id` on the `anthropic_workspace` resource identifies a customer-managed encryption key (CMEK) configuration, and the field is write-once. Once a key is attached to a Workspace it cannot be detached or replaced, and a plan that changes the value fails.

Rotation happens somewhere else. Helena rotates the underlying key on her cloud KMS, the key management service that holds it, and the `external_key_id` stays the same. Her Terraform configuration needs no edit for the rotation.